**Why the figure has working parts**

Ingrid edits a museum newsletter and asked Claude on the web to visualize how a medieval trebuchet throws a stone. She expected something like a painted picture. She got a diagram with controls that respond when she uses them, and she wonders what kind of thing it is.

It is a custom visual, a beta feature available to all Claude users on web and desktop, in chat and Cowork. Custom visuals aren't photos or illustrations. Claude builds them using HTML, the same building blocks as web pages. For that reason they are interactive and specific to the question asked, where a static image would be fixed.

If Ingrid wants a still version for the newsletter, Copy as image gives her a static snapshot. Download saves the visual as an .svg or .html file.